**Q: The API returned a field that the generated types in anthropic-sdk-rust lack. Where does the fix go?**

In the OpenAPI spec, from which most of the Anthropic SDK for Rust is generated. The repository's CLAUDE.md calls it a spec bug when the generated types can't represent a real response, as with a missing field, an unknown enum member or a nullability mismatch. Broken generated plumbing, meaning request building, retries, SSE decoding or serialization, is a generator bug instead.

In both cases, generator-owned behavior is fixed in the generator or the spec. If a local patch has to land first, say in the PR that the real fix is upstream.